**Case study: one Claude Sonnet 5.5 application, two migration outcomes**

A software testing company uses Claude Sonnet 5.5 in two separate pieces. One is a computer use agent on Amazon Bedrock that clicks through desktop applications. The other is a batch job that writes long test plans. The company evaluates both for Claude Opus 5.6.

*The computer use agent moves, after three changes.* It declares `computer_20251124`, which Claude Sonnet 5.5 accepts on Amazon Bedrock and Claude Opus 5.6 rejects there with a 400 error. First, the team declares the toolset, whose entry takes no name or display dimensions:

```python
tools = [{"type": "computer_toolset_20260801"}]
```

Second, it drops the beta header that belonged to the earlier version. Third, it updates the agent loop to handle every `tool_use` block in a turn, read the action from each block's `name` instead of `input.action`, and echo `toolset_name` on each matching result.

*The batch job splits.* It sends the `output-300k-2026-03-24` beta header, which raises the batch `max_tokens` cap to 300,000 on Claude Sonnet 5.5, as it does on Claude Sonnet 5, Opus 5.5, Opus 5, Opus 4.8, Opus 4.7 and Opus 4.6. Claude Opus 5.6 doesn't offer this extended batch output. Its ceiling is 128,000, and a larger value returns an error with or without the header.

Most test plans fit, so those requests move with `max_tokens` at 128,000 or lower. A few plans need around 250,000 output tokens in a single turn, and they remain on Claude Sonnet 5.5.